**Q: Doesn't the Clinical Trial Forecast skill mark the drug as non-public unless I say otherwise?**

A: It works the other way around. In the `project.json` configuration of the Clinical Trial Forecast skill, from Anthropic's anthropics/life-sciences repository, the `asset` field describes the drug under test and carries a `public` flag. The `forecast_scope.md` prompt has Claude set `public` to true for a drug named in a public registry record, which is the usual case, and to false only if the person asks for the drug to be kept confidential. The rest of `asset` is `name`, `code` (a sponsor code, or `""`), `developer`, `modality` and `stage` (for example "phase 3").